While wiring a chat box into a real-estate listing editor, a developer working in a plain text editor has to write his Java imports by hand. He guesses that the classes for passing along a user's text live beside `SessionCreateParams`, and the guess does not resolve.

In the Java SDK for Claude Managed Agents, a user message goes to a session as an event, and the two classes involved sit one level deeper than the session classes. Both `EventSendParams` and `BetaManagedAgentsUserMessageEventParams` come from `com.anthropic.models.beta.sessions.events`, while `SessionCreateParams` comes from `com.anthropic.models.beta.sessions`.

```java
import com.anthropic.models.beta.sessions.events.BetaManagedAgentsUserMessageEventParams;
import com.anthropic.models.beta.sessions.events.EventSendParams;

client.beta().sessions().events().send(session.id(), EventSendParams.builder()
    .addEvent(BetaManagedAgentsUserMessageEventParams.builder()
        .addTextContent("Shorten this listing description")
        .build())
    .build());
```

He should open the session's event stream before sending, because events from before the stream opens are not delivered on it.